**Q: My understanding is that once a service account's token has the `org:admin` scope, it can do anything in our Claude API organization. Correct?**

That is mistaken. A token with the `org:admin` scope can do only what the service account's roles allow, so the scope does not override the role. The org-level role is held in the service account's `organization_role` field, which is `developer` or `admin`, and Create Service Account (`POST /v1/organizations/service_accounts`) defaults it to `developer`. When such a token can't perform an action you expected, check the account's role as well as the token's scope.

Workload identity federation rules are what target a service account and carry its authorization. The rules that grant `org:admin` are managed in the Console.